**I'd love to have Claude log in to my bank each month and pay my bills. Should I use the built-in browser or Claude in Chrome for that?**

Neither. Anthropic strongly advises against using the Claude Desktop built-in browser or the Claude in Chrome extension to manage or take actions involving sensitive information. That includes financial accounts, medical information, and other people's personal data, so switching browsers doesn't change the advice.

Once you're signed in to a site in the built-in browser, Claude can act as you there. The safeguards in both browsers reduce the risk of prompt injection, where hidden webpage instructions try to redirect Claude, but can't remove it. Handle payments, banking, and medical accounts yourself, in your own browser.